Someone writing a terminal helper for aquarium upkeep wants each part of a reply labeled on screen: the reasoning, the tank record being fetched and the advice. A first attempt read `.text` from everything in the reply and failed on the parts that were not text.

A Claude API response holds a list of content blocks, and each type keeps its data in a different field. In Python, loop over `response.content` and match on `block.type`. Thinking is in `block.thinking`, a tool call's arguments are in `block.input`, and ordinary text is in `block.text`.

```python
for block in response.content:
    match block.type:
        case "thinking" if block.thinking:
            print(f"[thinking] {block.thinking}")
        case "tool_use":
            print(f"[tool_use] {block.input['id']}")
        case "text":
            print(f"[text] {block.text}")
```

The `if block.thinking` guard skips thinking blocks that have no text. Here the tool takes an `id` argument. Requesting `thinking={"type": "adaptive", "display": "summarized"}` gives thinking blocks text to print.